**Why does our test command have a `-p` flag with a tiny module?**

*Cleaning up CI for a project on the Anthropic Python SDK. I want to fold this one-call module into `conftest.py` and drop the flag. Safe?*

Leave it as it is if the suite uses `respx` or `pytest-httpx`. Those tools patch `httpx`, while the SDK sends requests with the `httpx2` fork, so they only see SDK calls after `httpx2.alias_httpx()` has made `import httpx` resolve to `httpx2`. The call must come before anything imports `httpx`, and those plugins import it before `conftest.py` runs.

That is why the call lives in a module of your own, named however you like:

```python
# early_alias.py
import httpx2

httpx2.alias_httpx()
```

```bash
python -m pytest -p early_alias
```

The `-p` option loads that module first.